Minimum cacheable prefix is a per-model value in Claude API prompt caching: each model sets its own threshold below which a prefix is not cached. A model change can therefore move a short prompt across the line in either direction. After any switch, re-check whether a short prompt still caches, or whether one that previously missed now does, for example by reading `cache_read_input_tokens` in the usage.